A hobbyist who streams computer-generated art into weekly Zoom meetups put her whole sending loop inside the function that fires when the meeting is ready for video. Now her pictures are not going out.

The Windows Meeting SDK guide in the Zoom plugin (partner-built/zoom-plugin in anthropics/knowledge-work-plugins) explains the cause: sending frames inside SDK callbacks blocks the SDK. The guide says threading is required when sending raw data, and that frames should always be sent from a separate thread. For a virtual camera, which is an `IZoomSDKVideoSource` implementation, the callback is `onStartSend()`, called when the SDK is ready. It should only launch the thread:

```cpp
void onStartSend() override {
    std::thread([this]() { SendFrames(); }).detach();
}
```

Her loop moves into `SendFrames()`, which runs on the detached thread. The guide's troubleshooting table matches this, attributing "Frames not sending" to blocking in a callback.